A DMCA counter-notice, as the takedown skill in Anthropic's claude-for-legal ip-legal plugin describes it, is the filing that puts removed content back up unless the original sender of the takedown sues within 10–14 business days. The skill calls counter-notices "the step before litigation." Its counter mode, run as `/ip-legal:takedown --counter`, drafts them under 17 U.S.C. §512(g)(3) for an attorney to review.